Field technicians at an elevator maintenance company upload photos of control panels to Claude all day. The developer's screener looks for a classification tag on each photo, finds nothing useful, and has no rule for what comes next.

Inference hooks file checks (beta) on Claude Enterprise send each covered upload to the AI security server as a file frame. For images, `file.sensitivity_labels.type` is `not_applicable`, meaning Anthropic doesn't read Microsoft Purview sensitivity labels from this kind of file. Labels reveal nothing about the photo either way.

The server has to choose allow or deny from the frame's other fields. It can also use the file's content if the company sends it, through **Send file content**, which is off by default. One caution for the rule: a person can cause `not_applicable`, for example by putting a labeled file in a ZIP file.